**Q: A coworker told me Claude Code started out as something Anthropic made for its own developers, and that they ended up using it for things that aren't coding at all. Is that true?**

Your coworker is right on both counts. Anthropic says it originally built Claude Code, an agentic coding solution, to support developer productivity at Anthropic. By the time of its September 29, 2025 article "Building agents with the Claude Agent SDK," the company reported that Claude Code had become far more than a coding tool over the preceding several months. Anthropic had been using it for deep research, video creation and note-taking, among other non-coding applications. The article added that Claude Code had begun to power almost all of Anthropic's major agent loops.